**Q: I assumed storing a prompt in the cache bills like ordinary input on Claude Mythos 5. Wrong?**

Yes, a cache write costs more than plain input, and the price depends on which cache duration you write to. On Claude Mythos 5, the rates per million tokens (MTok) are:

| Token type | Price |
| :-- | :-- |
| Base input | $10 |
| 5-minute cache write | $12.50 |
| 1-hour cache write | $20 |

Take a 400,000-token prompt. As regular input it costs $4. Written to the 5-minute cache it costs $5, and written to the 1-hour cache it costs $8. The saving comes on the read side, where Claude Mythos 5 charges $1 / MTok. Cache read rates differ by model, so that figure applies to Claude Mythos 5.